**`output_config.format`: instead of a prefill, never with one**

`output_config.format` is the Claude Messages API setting for structured outputs, which make the response follow a JSON schema. An `enum` inside the schema restricts a value to fixed options, apart from capitalization on Claude 5.5 and earlier models. The feature stands in for a prefill, the developer-written `assistant` message placed last in `messages`. Combining the two fails: on Claude 4.5 and earlier models, where prefills are otherwise accepted unless the model is retired, a request that has both returns a 400 error.